The listening mode setting in Claude's voice mode offers two choices. Hands-free means Claude listens the whole time, so you can speak whenever a thought arrives. Push-to-talk, offered in the iOS and Android apps, means Claude hears you only while you hold the button, and letting go sends what you said. Separately, you can mute the mic during a voice conversation whenever you do not want Claude listening.